When a response from Claude Opus 5.5, Claude Sonnet 5.5, Claude Fable 5.1 or Claude Haiku 5.5 ends early, the follow-up Claude API request has to ask for the rest from the user side. Closing the request with an assistant message, called an assistant prefill, brings a 400 error on these current models and is accepted only on the legacy Claude Haiku 4.5. The working approach is a new user turn that tells Claude to resume, with wording such as "Continue exactly where you left off."